**We use the in-app Google sign-in in Claude Desktop on 3P, but staff log in to everything through Okta. Can I point that sign-in at Okta's login page so nobody needs a Google password?**

Not directly. The in-app Google sign-in always opens Google's authorization endpoint, since Google Cloud's Agent Platform (formerly Vertex AI) accepts only access tokens that Google issued. You can still remove the Google password by configuring Cloud Identity as a broker, so that users authenticate with your own identity provider. Okta works for this, as do Microsoft Entra ID, Ping and an in-house SAML IdP. If you would prefer not to provision Google identities at all, the separate in-app Workforce Identity sign-in is the recommended route for users without Google accounts.